**One pinned agent among unpinned ones**

Imagine a lead agent and two subagents that pin no inference geography, plus a workflow agent that does. Saving that lead in the Claude Managed Agents beta is rejected with a 400 validation error, since a partial pin counts as a mismatch in `workflows.predefined_agents` just as it would in `subagents.predefined_agents`. The same test repeats if an override at session creation changes any pin. The configuration passes when all agents carry an identical `inference_geo` in their definition's `model`, or when all leave it out. Both lists need `multiagent_20261001`, a type missing on Amazon Bedrock.